**Checking blockchain logs, usage and billing from Claude**

Someone who wants to see endpoint logs from Claude has `list-endpoint-logs` and `get-endpoint-log-details` available. Endpoint metrics map to `get-endpoint-metrics`, RPC usage maps to `get-rpc-usage`, and billing information maps to `get-billing`. Together these five monitoring and billing tools form part of QuickNode, the blockchain infrastructure connector listed in the Claude marketplace under the tagline "Manage blockchain infrastructure right in Claude."